**Q: New to this. What does "semantic tool search" actually mean for a Claude app?**

It means treating tools as discoverable resources, things Claude looks up when a task calls for them. A tool definition is the name, description and input schema that tell Claude what a function does and how to call it. Normally a developer sends those definitions with the request. In the pattern taught by the Claude Cookbook recipe "Tool search with embeddings", the developer does not front-load hundreds of definitions. Claude is given a single tool, `tool_search`, which returns relevant capabilities on demand. The "semantic" part refers to embeddings, numeric representations of meaning, which the Python recipe uses to discover the tools that fit the task context.